**Q: Can I declare MCP servers in my Claude Code plugin's `plugin.json` rather than `.mcp.json`? And if both define `db`, which one wins?**

Yes. The manifest at `.claude-plugin/plugin.json` has an `mcpServers` key that accepts an inline map of servers, a path to a JSON file, or an array of those. Here is the inline form:

```json
{
  "name": "my-plugin",
  "mcpServers": {
    "db": {
      "command": "node",
      "args": ["${CLAUDE_PLUGIN_ROOT}/server.js"]
    }
  }
}
```

On a name clash the manifest wins. If the plugin's `.mcp.json` also declares a server called `db`, the manifest's `db` replaces it.